Images that lack alt-text, the written descriptions attached to pictures, pose a problem for later readers who rely on Claude to understand a doc, because the skill's guidance holds that Claude won't be able to see them. For that reason, when someone is revising an existing shared document, Claude is instructed to pull up its current state via an integration, look for such images and offer to generate descriptions. Users who agree are asked to paste every image into the chat. The instruction comes from Anthropic's doc-coauthoring skill in anthropics/skills.